**Q: I assumed `find-misconceptions` in the Oak National Academy plugin for Claude just hands back a bare list of common errors. Is that all it does?**

No, each misconception comes with more than a label. As the plugin's Claude marketplace listing describes it, `find-misconceptions` surfaces the pupil misconceptions that Oak has documented for a topic and pairs each one with two further pieces of information: where that misconception surfaces in the teaching sequence, and a concrete teacher response. The misconceptions are the ones Oak itself has recorded. The component is meant for questions such as what pupils get wrong in a given topic.